**Claude Design in brief**

Claude Design gives frontend work an interactive home outside the Claude API. It supplies a canvas and design tools, and Claude uses them to generate designs and then iterate on them interactively. It suits a developer who would rather shape an interface directly than send API requests. Anthropic's getting-started article is at https://support.claude.com/en/articles/14604416-get-started-with-claude-design.